**Async Java calls delayed while streams are open**

If asynchronous Claude API calls in the Anthropic Java SDK stall whenever several async streams are running, look at how the client's executors were configured. An async stream keeps one handler thread for its whole duration. When those threads come from a limited pool that also starts requests and processes responses, a small number of streams can leave nothing free. That situation arises from giving one bounded executor to both `streamHandlerExecutor` and `completionExecutor`, a configuration to avoid.